# Decision guide: a custom connector by URL or a desktop extension in Claude

When the Model Context Protocol (MCP) server you need isn't in Claude's Connectors Directory, you have two ways to add it. In both cases, remember the difference in trust: the directory contains Anthropic-verified connectors alongside community connectors, whereas a connector you add yourself links Claude to an unverified service.

## Add it by URL for internet-hosted services and public APIs

A custom connector points Claude at a remote MCP server. It works on Free, Pro, Max, Ultra, Team, and Enterprise plans.

- **Risk to know about:** prompt injection. Claude has built-in protections against it, and you should still be aware of the risk before you connect.
- **Everyday control:** the toggles in the chat **+** menu. Switch off any connector that you aren't using.

## Install a desktop extension for local files, local tools, or offline work

A desktop extension is a local MCP server packaged with MCPB (MCP Bundles). It works in the Claude desktop app when you're signed in to claude.ai, and it also suits sensitive enterprise data.

- **Reach:** the extension operates with your user permissions and is confined to what you can access yourself.
- **Data:** it transmits none unless it was explicitly designed to.
- **Organizational control:** administrators can revoke the extension, and Enterprise organizations have full audit capability.

| Your situation | Choice |
| - | - |
| You have the URL of a remote MCP server | Custom connector by URL |
| You have a desktop extension | Install it in the Claude desktop app |